**"Test setup" says my bucket comes from an earlier setup template. Must I rebuild it?**

You update it with the current file. These steps apply to a Google Cloud Storage bucket for customer-owned storage in Enterprise Frontier Safeguards (beta), whether the message came from **Test setup** in the Claude Console or the Admin API's activate request:

1. Add any new Anthropic accounts wherever you listed the existing ones.
2. Click **Finish setup**, enter your project's ID, and download the file over the old one in your folder.
3. Run `terraform init`, then your apply command with the same values.
4. Wait 10 minutes, then test or activate again.

Read the plan in step 3. If it fails, or would destroy or replace anything, answer `no` and contact your Anthropic account team.